# Scheduled work and GitHub in Claude Tag

Claude Tag gives Claude its own identity on GitHub so that a team can hand it code work such as branches, pull requests, review and CI follow-up. Some of that work is interactive: a person asks, and Claude acts. The rest is scheduled, and Claude Tag calls these scheduled jobs routines.

A routine has no GitHub setup of its own. It runs over the connection that already serves interactive work, so an admin has nothing more to configure before a team schedules a job against a repository.

What happens when a routine can't reach its repository depends on whether the job repeats.

**Recurring jobs** tolerate a temporary failure. Claude Tag skips the affected run and tries again at the next scheduled time. The job disables itself after three consecutive failed runs that span at least an hour. Both parts of that rule count: the failures must come three in a row, and they must stretch across an hour or more. A daily job that can't reach its repository on Monday, Tuesday and Wednesday meets both conditions and turns itself off. If the same job fails on Monday and succeeds on Tuesday, it has lost one run and keeps its schedule.

**One-time jobs** get no retry. The first failure to reach the repository disables the job, and the reason is displayed on the routine's page.